**Classic project or the new version: which one am I creating in Claude?**

*Our company is on the Team plan, and I now see something called Project coordinator when I set up a Claude project. I want the kind of project I'm used to. How do I get that?*

Turn Project coordinator off while you create the project, and the result is a classic project. On Team and Enterprise plans where an owner has turned on the new version of projects, which is in beta, you can create either kind: a classic project or a new-version one. One difference matters for teamwork, because projects in the new version (beta) can't be shared.